**Q: Did Anthropic ever bring fast mode to Claude Opus 4.7, and if so, when?**

Yes. Anthropic's changelog entry dated May 12, 2026, titled "Fast mode now supports Claude Opus 4.7," announced that the fast mode research preview had added that model. Fast mode is the option that generates output much faster at premium pricing. The entry carried the Beta label and listed API as the account type, so it concerned developers who call Claude through the API. Fast mode already existed for Claude Opus 4.6 at that point, and the May 12 entry extended it to Opus 4.7 with the same pricing, rate limits, and access.